# Four gates that a memory store must pass in a self-hosted sandbox

In Claude Managed Agents (beta), a session gains persistent memory through a `memory_store` resource. On a `cloud` environment Anthropic mounts it as a live FUSE mount at `/mnt/memory/<name>/`. On a `self_hosted` environment, where a worker that you operate runs the tools, four conditions must all hold.

**Gate one is the platform.** Claude Platform on AWS rejects a memory store on a self-hosted environment at session create. Claude Models on Google Cloud (Anthropic managed) does not support memory stores on self-hosted sessions either. Both platforms attach them normally to sessions on `cloud` environments.

**Gate two is the language.** Worker helpers ship in the Python, TypeScript and Go SDKs only. Java, Ruby, PHP, C# and Rust include neither `EnvironmentWorker` nor a poller, so teams in those languages use one of the three SDKs or the `ant` CLI. Those options do not support Claude Models on Google Cloud (Anthropic managed).

**Gate three is the worker.** The `ant` CLI can serve a self-hosted environment but does not mount memory stores. Memory requires `EnvironmentWorker`, which downloads each store to `/mnt/memory/<store-name>/` and then syncs it on an interval. What the agent sees is a synced copy, not a live mount.

**Gate four is the way you attach it.** For sessions and deployments alike, `memory_store` is the single resource type that a self-hosted environment accepts, and `file` and `github_repository` are refused. When a deployment targets a self-hosted environment, the Console deployment form offers no memory store option, so attach the store with the API or an SDK.